Tide tables and harbor notices come from public websites, so a sailing school's trip-briefing agent needs outbound web access. Its developer assumes that the cluster's own API is out of the agent's reach.

In the standard Kubernetes install of self-hosted Claude Managed Agents, sandboxes can reach the public internet. A cluster's API endpoint usually has a public address, so they could reach that too. Listing the address under `egress.clusterCIDRs` when installing the sandboxes chart blocks it.

On GKE, this command prints the address, with your cluster's name in place of `my-cluster`:

```bash
gcloud container clusters describe my-cluster --format 'value(endpoint)'
```

The address goes into `cma-values.yaml`:

```yaml
egress:
  mode: publicInternet
  clusterCIDRs:
    - 203.0.113.10/32
```

With `egress.mode: publicInternet`, code in a sandbox can still send any data that it can read to the public internet. Agents that handle sensitive data or untrusted content call for a narrower mode, chosen before the install.